**Why MCP tool results need converting before they reach Claude**

Content blocks in the Model Context Protocol (MCP) are not the same as content blocks in Anthropic's Messages API. A client that calls an MCP tool and reports the outcome to Claude therefore has to translate the result first. In MCP's TypeScript client tutorial, which uses TypeScript MCP SDK 2.0.0 or higher, the translation takes a `CallToolResult` and produces an `Array<Anthropic.TextBlockParam | Anthropic.ImageBlockParam>`, which then fills the `content` of a tool result:

```typescript
toolResults.push({
  type: "tool_result",
  tool_use_id: toolUse.id,
  content: toolResultContent(result),
  is_error: result.isError === true,
});
```

The converter, defined above the `MCPClient` class, is `toolResultContent`.